`/v1/organizations/plugin_marketplaces/{marketplace_id}` is a path in the Claude API's beta Organization endpoints that serves two operations on a plugin marketplace, the container that Plugins live in. A `GET` retrieves the marketplace by its ID. A `POST` sets the default installation setting of one of the organization's own marketplaces. That default becomes the organization-wide setting of every Plugin in the marketplace that has no setting of its own, and it also covers Plugins added later.

```
GET  /v1/organizations/plugin_marketplaces/{marketplace_id}
POST /v1/organizations/plugin_marketplaces/{marketplace_id}
```